# Decision Guide: Does This MCP Lifecycle Change Need a SEP?

A SEP is the reviewed proposal used to change the Model Context Protocol (MCP) specification. SEP-2596 (Final, created 2026-04-17) settles which steps in retiring a feature call for one.

| What you want | SEP needed? |
| - | - |
| Deprecate an Active feature | Yes |
| Remove a Deprecated feature after its minimum window | No |
| Extend the timeline | Yes |
| Shorten the timeline | Yes |
| Restore the feature to Active | Yes |

**Carrying out the removal.** This is the one step without a SEP of its own. After the minimum deprecation window has passed, the Core Maintainers decide it during release preparation, at their discretion and under the governance decision process. Every other change to a deprecation or removal goes through a SEP.

**Asking for more time, or for the feature back.** Any contributor can propose a deprecation, an extension or a restoration through the SEP process. The proposal needs a sponsor, who must be a Maintainer or a Core Maintainer.

**Asking for less time.** Going below the twelve-month floor is called expedited removal, and it is available only when the feature presents an active security risk. The policy defines that as a vulnerability with a published security advisory or documented in-the-wild exploitation, for which no in-place mitigation exists. At least ninety days MUST still separate the feature becoming Deprecated from its earliest removal.

**Choosing where the shortened window is recorded.** Core Maintainers must approve it under the governance decision process. The approval goes into the deprecation SEP itself, unless the risk surfaces after that SEP is already Final. In that case a short expedited-removal SEP that references the original carries the approval.